**One handler for every tool event, or several?**

*My Python client follows dynamic workflow runs in Claude Managed Agents (beta). Can all tool calls share a code path?*

Branch on `evaluated_permission`. A custom tool call with `allow` gets answered on arrival; if the server refuses the answer with a 400, log it and continue:

```python
case "agent.custom_tool_use" if event.evaluated_permission == "allow":
    result = call_tool(event.name, event.input)  # your function
    try:
        client.beta.sessions.events.send(
            session.id,
            events=[{
                "type": "user.custom_tool_result",
                "custom_tool_use_id": event.id,
                "content": [{"type": "text", "text": result}],
            }],
        )
    except anthropic.BadRequestError as error:
        print(f"Answer to {event.name} refused: {error.message}")
```

An `agent.tool_use`, `agent.mcp_tool_use` or `agent.custom_tool_use` with `ask` waits indefinitely until you answer, so it needs its own branch. Deny when unattended, and never allow every call, because that turns `always_ask` into always allow.